**I'm new to all this. Claude built my plugin in a chat and I clicked Save plugin, so I never saw any files. How do I get files out so I can try for the directory?**

Return to the conversation where Claude made the plugin, whether you started it from **Create with Claude** in claude.ai or in the Claude desktop app. In that conversation, ask for the plugin with this wording:

```
as a plugin folder I can push to GitHub for the directory
```

Claude produces a zip, which you download. **Save plugin** added the plugin to your account, but Anthropic's directory reads plugins from a GitHub repository, which is why you need the folder. Review what's in the zip before pushing it, because Claude leaves placeholders such as your name for you to complete.